**What happens when a Claude Code self-hosted runner stops polling**

About 60 seconds after a runner quits polling, it loses its hold on a session, and the server may need a few minutes or more to requeue that session for a different runner. Normally the hold is renewed by every poll, which also acts as the heartbeat. The runner acquired it earlier by claiming the session from the queue that Anthropic's control plane fills, before cloning the repository and spawning the child Claude Code process that streams events over HTTPS. This hold is the lease. It applies to Claude Code self-hosted environments, a Team and Enterprise public beta.